**Sending a Bun app's Claude requests through a proxy**

A developer writes a command-line changelog generator that runs on Bun and calls Claude with the Anthropic TypeScript SDK, which supports Bun 1.0 or later. She wants its traffic to go through a proxy at `http://localhost:8888`. The snippet a colleague shared was written for Node.js: it installs `undici` and builds an agent object.

Proxy settings in this SDK are specific to the runtime, and Bun's version is shorter. All runtimes use `fetchOptions`, the object that adds custom settings to the SDK's `fetch` calls. On Bun it takes a `proxy` field whose value is simply the URL as a string:

```typescript
const client = new Anthropic({
  fetchOptions: {
    proxy: "http://localhost:8888"
  }
});
```

The Bun setup involves no extra package and no agent. Her colleague's `dispatcher` option is the Node.js pattern, and Deno uses a third form, in which an HTTP client object is passed as `client`.